`claude.project.` followed by a tag's name is the attribute under which your collector receives usage tag values (beta) from Claude Desktop on 3P, once you have set up the export. A tag named `client` arrives as `claude.project.client`. The prefix stays the same whether the tag is on a project, a chat, or a session. Summing the `claude_code.cost.usage` metric by `claude.project.client` gives the cost by client.